Deferral capacity and a second plan that nobody checked are examples of current-year tax items with deadlines, which form one of two horizons in a household's full tax opportunity picture. A financial advisor can have that picture built in Claude from every analyzed meeting on record for the household. The skill responsible is tax-opportunity-scan in the Zocks Advisor Intelligence plugin, which accepts only the Zocks MCP connection and refuses transcript uploads as a substitute.